A drop of more than 40% in revert rate, the rate at which merged changes get undone, is what Anthropic says it achieved while its merged pull requests more than doubled. In Anthropic's telling, machines took over most of the reading and people concentrated their attention where the risk is. These figures are Anthropic's own claim, given in its description of the November 18, 2026 webinar "How the Claude Code team does code review."